**What the web search tool works best for**

Claude's built-in web search tool, available in the Claude API once an organization enables it in the settings console, lets Claude search the internet to answer questions. It works best for four kinds of need:

- current events and recent developments
- specialized information that is not in Claude's training data
- fact-checking and finding authoritative sources
- research tasks that require up-to-date information